# Postmortem: the planning panel went blank after an advisor upgrade

**What happened.** A data-cleaning app, written with the Python SDK, uses the Claude API advisor tool (beta). In that tool an executor model does most of the generating and an advisor model supplies planning guidance. The executor was `claude-haiku-4-5`. For new conversations, the team switched the advisor from `claude-opus-4-8` to `claude-opus-5-6`. Requests succeeded, but the panel that displayed the advisor's plan stayed empty.

**Cause.** The display code checked only the block type:

```python
if block.type == "advisor_tool_result":
    panel.show(getattr(block.content, "text", ""))
```

Every advisor response arrives as an `advisor_tool_result` block, so this test always passed. The block's `content` is what differs: it is a discriminated union of `advisor_result`, `advisor_redacted_result` and `advisor_tool_result_error`. Claude Opus 4.8 returns plaintext as `advisor_result`, with `text` and `stop_reason`. Claude Opus 5.6 returns `advisor_redacted_result`, with `encrypted_content` and `stop_reason`, so reading `text` yielded nothing.

**Fix.** The code now branches on the content type:

```python
if block.type == "advisor_tool_result":
    c = block.content
    if c.type == "advisor_result":
        panel.show(c.text)
    elif c.type == "advisor_redacted_result":
        panel.show("Advisor consulted (output encrypted)")
    elif c.type == "advisor_tool_result_error":
        panel.show(f"Advisor failed: {c.error_code}")
```

**What could not be restored.** The encrypted payload is unreadable to developers; it can only be replayed, by appending the full `response.content` to `messages` on the next turn. Switching to a neighboring model would not have brought the text back, because these advisors all encrypt: Opus 5.6, Opus 5.5, Opus 5, Fable 5.2, Mythos 5.2, Fable 5.1, Mythos 5.1, Fable 5, Mythos 5, Sonnet 5.6, Sonnet 5.5 and Haiku 5.5.